Stepping through a tool conversation turn by turn gives a Go program more control, since it can process each message before asking for the next. In the Anthropic Go SDK, you write the loop yourself, check the error, and stop once the returned message is `nil`, which signals that the conversation has finished.

```go
// runner comes from client.Beta.Messages.NewToolRunner
for {
	message, err := runner.NextMessage(ctx)
	if err != nil {
		log.Fatal(err)
	}
	if message == nil {
		break
	}
	// Handle this turn's message...
}
```

The method that moves the `BetaToolRunner` forward a single turn is `NextMessage()`.